**If Claude Code restarts one of my background sessions, does it fall back to the default model and permissions?**

No. A background session is a Claude Code conversation that keeps running without a terminal attached, and a process called the supervisor sometimes stops and restarts it. When that happens, the session keeps the permission mode, model, and effort you chose for it, together with the configuration flags it carries. Changes made partway through count as well: if you switched models with `/model` or changed effort with `/effort` during the session, the restarted process uses those newer values. These sessions are managed through agent view (`claude agents`), which is in research preview.